Running a legal clinic staffed by students involves setting the clinic up, bringing students on board, taking in clients through a structured process, watching deadlines, and passing cases along when the semester ends. The Claude marketplace plugin listed for these tasks is Legal Clinic. Its marketplace page describes the deadline tracking as done with "malpractice-aware caution" and states that the plugin is "built within ABA Formal Op. 512."